A front-end developer at a photo-editing startup needs a screen that asks free users to upgrade. The designer insists it must look like the rest of the app, which already has its own established look and components.

That upgrade screen is a paywall, and the RevenueCat plugin for Claude Code has an agent for it. The Paywall Builder agent creates styled paywalls integrated with the app's design system, so the result draws on the design the team already uses. Paywall Builder is one of the plugin's three specialized agents for more involved tasks; the other two are Project Bootstrap, for full project setup, and Troubleshooting, for diagnosing subscription and purchase issues.